**One line's export is missing, the rest arrived. What does Claude for Manufacturing do?**

Under the plugin's shared guidance, "Absent is not zero, and stale is not current," partial data is reported as partial. When the export for one line or one system is missing, the skill is told to report on the data that is there and to name what is not. If three lines sent files and a fourth did not, for example, the output would cover the three and state that the fourth is missing. The guidance puts the thing to avoid in one sentence: "Do not let a section quietly shrink."